A tutoring startup splits its work between two people. One developer manages the Claude account behind the homework-help app, and a cloud engineer creates encryption keys in Google Cloud. The cloud engineer asks what she needs from the Claude side before making the key.

For customer-managed encryption keys (CMEK) with Google Cloud KMS, whoever creates the key needs the Anthropic organization ID. The value is the UUID alone, without the `org_` prefix.

The developer can copy it from either of two places:

- In the Claude Console, the **Organization** settings page at `https://platform.claude.com/settings/organization`.
- In claude.ai, the **Organization and access** page under **Organization settings**.

The cloud engineer uses the ID, in lowercase, in the label placed on the key: `anthropic-org-<ORGANIZATION_UUID>`.